**Event history** in AWS CloudTrail holds an entry for every time Anthropic assumes one of the IAM roles you created for customer-owned storage, the option in Enterprise Frontier Safeguards (beta) that uses your own Amazon S3 bucket. The entries are written to your AWS account. Select `us-east-2` before searching, because Event history displays a single AWS region at a time. Nothing has to be configured first, and the records stay available for 90 days.